A tool call in Claude Code can run into a request for authentication partway through, either from an MCP (Model Context Protocol) server or from a claude.ai connector. On December 16, 2026, Claude Code started responding to that request by asking the user to sign in. The feature that handled it was the sign-in prompt introduced in version 2.1.349.